**We run one Access Transparency log verifier per child organization. Does each get its own rate limit budget?**

They don't. The transparency log endpoints (in beta) draw on the Compliance API's rate limit, and that limit applies to each parent organization. The log has no separate allowance, and your verifiers for different children under one parent count against the same limit.

When you exceed it you get `429`. Read the `retry-after` header and wait as it directs before sending the request again. Handle `503` separately: it signals that the log is temporarily unavailable, and the right response is to retry with backoff. Both errors arrive in the standard Compliance API JSON error envelope.